A data scientist logs in through her company's identity provider and copies a teammate's session request, which names an AWS role. It fails for her, though it works for the teammate, who signs in as an IAM role.

In Claude Managed Agents on Amazon Bedrock (beta), a caller signed in through an identity provider (`person_actor`) cannot name a role. Any `POST /anthropic/v1/sessions` request from her that holds `execution_identity` or `role_arn` fails. She must leave out both fields and send in `agent` only the ID of an agent that has an `execution_identity`, meaning an IAM role set on the agent. The session then runs as the agent's role. If the agent has no role, the request fails with a 400 error.

```json
{"agent": "<ID of an agent with an execution_identity>", "environment_id": "<sandbox ARN>"}
```